**Can I treat the Purview labels in the Compliance API settings response as the complete list of what's blocked for our Microsoft tenant?**

You can't. `GET /v1/compliance/organizations/{organization_id}/settings` returns `purview_blocked_sensitivity_labels`, which holds only that organization's own list of blocked Microsoft Purview sensitivity labels. Every item carries `entra_tenant_id`, identifying the Microsoft Entra tenant the label belongs to, and `label_id`, the label's ID in Microsoft Purview.

The list can differ from actual blocking in two directions. A label blocked for the same tenant by some other route, such as by another organization, does not show up. And where label blocking is not available, a label that is listed may not be blocked.